# Timeline: From First Request to Standing Schedule in report-pack

This sequence follows a new report through report-pack, the skill in Anthropic's Small Business plugin that delivers an owner's recurring numbers.

1. **The request.** The owner describes a pack, or names one that is already saved. Claude passes this to the `report-builder` skill, which owns the spec, data pull, math and workbook. The report-pack skill tells Claude to rebuild none of that logic.

2. **The lookup.** Before anything else, `report-builder` checks its saved definitions. A match reruns without interviewing the owner again. With no match, it builds the spec and the owner confirms it once before the pack runs.

3. **The data.** If the owner has no connectors at all, Claude asks once for a CSV export and runs the identical report from the file. The cadence is kept in that case too.

4. **The outputs.** `report-builder` returns a chat summary, an XLSX workbook and a saved definition.

5. **The handoff.** Claude moves on to the `business-pulse` skill, which supplies a context snapshot, without pausing for approval. Both steps are read-only: nothing is sent, posted or written to a ledger, so the owner has nothing to approve between them.

6. **The offer.** After a run that the owner found useful, and no earlier, Claude offers a schedule a single time, in plain words such as "Want this every Monday morning?" The skill calls a cadence offered on a pack that nobody has seen yet "a subscription pitch."

7. **The answer.** On a yes, Claude saves the cadence with the report definition in `report-builder` and confirms in one line: "Saved. This runs every Monday morning." On a no, or on silence, Claude drops the offer and never asks again.